Where does an Amazon Bedrock bearer token go when the standard SDK client calls Claude on `bedrock-mantle`? It goes where an API key would. Ruby's `Anthropic::Client` and Python's `Anthropic` accept it as `api_key`. PHP's `Anthropic\Client` and TypeScript's `Anthropic` accept it as `apiKey`, and C#'s `AnthropicClient` as `ApiKey`. Go passes `option.WithAPIKey()` to `anthropic.NewClient()`. Java calls `.apiKey()` on `AnthropicOkHttpClient.builder()`, and Rust calls `.api_key()` on `Client::builder()`. This arrangement is limited to bearer tokens, so SigV4 signing needs the Bedrock Mantle client instead.